**What `api_actor` tells you about a Claude Tag change**

`api_actor` appears as the actor of an Activity Feed event when the change came through the Claude Tag API, which is in beta and offered to Claude Enterprise organizations only. The actor carries an ID with the `apikey_` prefix. That ID belongs to the Enterprise Admin API key used for the request.